**I'm sizing a database table for Claude Platform user profile IDs. Do I key it by login or by company account, and do our own engineers' test calls need a row?**

When the end customer is a company, key it by company account. A user profile is the record that lets Anthropic tell one end customer's Claude API traffic apart from the rest, and each end customer gets exactly one. A company counts as a single end customer, however many people there log in.

Suppose Dana and Luis both work at the same client firm. Requests you make for either of them carry the firm's one user profile ID, as does every request for anyone else at that company.

Your engineers' calls need no row, because your own usage doesn't need a user profile.